Flat gray boxes bore Camille, an illustrator who uses the Claude Desktop app's Code tab to maintain her portfolio site. She pictures Claude's replies as soft blue cards that lift slightly off the page.

Two box properties in a Claude Code mod's message style cover this. The mod is a plugin that passes a `style` object to `$.theme.set`. `shadow` is an object with `x`, `y`, `blur`, and `color`, while `fill` draws a gradient or a vector drawing behind the text:

```javascript
const style = {
  AssistantMessage: {
    shadow: { x: 0, y: 2, blur: 8, color: 'rgba(0, 0, 0, 0.15)' },
    fill: { gradient: { stops: ['#dbe8ff', '#c4d6f5'] } },
  },
}
```

`AssistantMessage` targets each block of text in Claude's replies. Camille needs Claude Code v2.1.329 or later in the Code tab. The terminal, VS Code extension, and mobile app show messages without the style.